# Design note: an internal "add to group" tool on the Claude API

**Goal.** Team leads pick a person and an RBAC Group in a small internal tool, and the tool creates the membership through the Claude API's Add RBAC Group Member endpoint.

**Precondition.** The RBAC Groups API, including the endpoint for adding members, is available only to Claude Enterprise organizations. The tool is built for an organization of that kind and cannot serve any other.

**Groups in scope.** The tool offers only groups whose membership the API can change. A group with source type `"scim"` was provisioned by an identity provider, and the API cannot modify who belongs to it, so such groups are left out of the picker.

**Inputs.** Each submission needs two strings. The group's ID goes into the path as `rbac_group_id`, and the User's ID goes into the body as `user_id`.

**Handling the reply.** A successful call returns an `RBACGroupMember` object, which the tool uses in three ways:

- It checks that `type` equals `"rbac_group_member"`. That value never varies for RBAC Group Members, so it works as a fixed sanity check.
- It shows `email`, the email of the User, in the confirmation message, because a team lead recognizes an address more readily than an ID.
- It parses `created_at` as an RFC 3339 date-time and displays it as the moment the User was added to the group, in place of the tool's own clock reading.